**How to edit a shared memory without losing someone else's write**

In Claude Managed Agents (beta), one memory store can be attached to several sessions, and your own code can edit the same memories through the API. A memory is a piece of content saved at a path in the store. When two writers touch one memory, the `content_sha256` precondition keeps your edit from replacing a change you never saw. The steps below use the Python SDK.

1. **Read the memory.** `retrieve()` calls `GET /v1/memory_stores/{memory_store_id}/memories/{memory_id}`. You get the whole content, always at its latest version.
2. **Build the new text** from `.content`.
3. **Update with a precondition** carrying the hash from the read in step 1.
4. **On a mismatch, start over.** The update takes effect only if the stored hash equals the one you supplied. Otherwise re-read the memory, recompute your change from the current text, and send it again with the new hash.

```python
current = client.beta.memory_stores.memories.retrieve(
    mem.id,
    memory_store_id=store.id,
)

client.beta.memory_stores.memories.update(
    memory_id=mem.id,
    memory_store_id=store.id,
    content=current.content + "\nWrap lines at 100 characters.",
    precondition={"type": "content_sha256", "content_sha256": current.content_sha256},
)
```

An edit that succeeds is also recorded. Each mutation of a memory produces a memory version, an immutable record whose ID looks like `memver_...`. The version endpoints show who changed what and when, let you inspect or restore an earlier snapshot, and offer redact for scrubbing sensitive content out of history. If two edits interleave in a surprising way, that history is where to reconstruct the order of events.